One extra segment, `workspaces`, separates the SDK path for a workspace's Claude rate limits from the path for the organization's limits. Rust writes `client.organization().workspaces().rate_limits()` and Java writes `client.organization().workspaces().rateLimits()`. Go and C# share `client.Organization.Workspaces.RateLimits`. PHP has `$client->organization->workspaces->rateLimits`, and TypeScript has `client.organization.workspaces.rateLimits`. In the Anthropic Python SDK, these workspace endpoints of the Rate Limits API are `client.organization.workspaces.rate_limits`.